**Recognizing a `drun_...` identifier**

An ID that begins with `drun_` identifies one run of a Managed Agents deployment, a beta feature of the Claude API. The object it belongs to has `type: "deployment_run"`. The same object tells which deployment produced the run (`deployment_id`), which agent was used (`agent`), when the record was persisted (`created_at`), what triggered it (`trigger_context`), and how it ended (`session_id` or `error`). These objects are typed `BetaManagedAgentsDeploymentRun` and fill the `data` array of `GET /v1/deployment_runs`.